Someone asking a data question about a "User" might mean an Account, which is an individual login or profile, or an Organization, a billing entity that can have multiple accounts. Each meaning has its own table and ID field, so a company data analysis skill is told to clarify which one is intended. This example, to be customized based on discovery, appears under Entity Disambiguation in the template of the data-context-extractor skill, part of the data plugin in Anthropic's anthropics/knowledge-work-plugins repository.